Getting from a stated learning goal to a recommended next step takes three stages in one Claude marketplace plugin: a diagnosis of the learner's needs, a real-time search of Coursera's catalog with delivery of matching content, and a closing stage called Path Finder that produces the recommendation. This sequence of diagnosing, searching and delivering, then recommending is how Learn with Coursera operates, with the Coursera connector required for its catalog tools.